**Is there a way to look up government contract data from inside Claude?**

Yes. GovTribe is listed in the Claude marketplace as an integration for searching government procurement and spending data. Its tagline on the listing reads "Search government procurement & spending data". The integration lets you search government contracts, awards and vendors directly from Claude. The data concerns U.S. procurement, and GovTribe's listing says it spans federal, state and local agencies. The marketplace page is at claude.com/marketplace/plugins/govtribe and carries an "Add to Claude" link that opens in a new tab.